**Can a link add a connector to Claude without confirmation?**

Clicking a shared link that prefills Claude's custom connector form does not add the MCP server, and it gives that server no permission the user hasn't confirmed. After signing in, if needed, the user lands on claude.ai's **Add custom connector** dialog. The name and URL fields are populated, and a notice says that an external link supplied them. The connector is added only once the user has looked over the values and confirmed. Filling in that form is the whole job of a custom connector install link.